Removing the eligibility mark and deleting the user profile are two actions that a platform offering Enterprise Frontier Safeguards (EFS) can use to end EFS for a customer, alongside moving the customer's traffic. Each leaves a recognizable trace. After the mark is removed, `programs.efs` on the customer's user profile reads `null` (`None` in Python and Rust, `nil` in Ruby, `Optional.empty()` in Java), and that result is expected. After a deletion, retrieving the profile that a status change event names in `data.user_profile_id` returns a 404 error.